`BetaManagedAgentsOutcomeEvaluationResource` is an object in the beta Sessions API for Claude Managed Agents on the Claude platform. It holds the evaluation state for a single outcome, and that outcome is one defined via a `define_outcome` event. Each such object covers one outcome rather than a group of them.